A hotel group's revenue assistant needs a deadline for its job runner. Claude writes code that calls `reprice_rooms` for each property, most runs finish in ninety seconds, and a large resort can take longer. The developer picked ten minutes because it felt safe.

Ten minutes is too long for these calls. They come through programmatic tool calling on the Claude Messages API, where code that Claude wrote invokes the application's tools, and the `caller` field of the `tool_use` block names code execution. The code waits about 4 minutes for the final result, so the runner's deadline belongs inside that window.

Async tools don't extend the limit, since a call from Claude's code can't be answered with `status: "running"`. If the resort's repricing is still going near the deadline, the application sends a final result saying that the work continues, and Claude gets the output from a later tool call.